Dana's orchestrator, written with the TypeScript Agent SDK, resumes Claude Code sessions that each have their own worktree, a separate working copy of the repository. Some resumes fail at launch, and she can't decide which ones deserve a second attempt.

The result message's `startup_failure_reason` field (Agent SDK v0.3.274 or later) has two values for this. `worktree_unverified` means the session's worktree couldn't be verified right now, and retrying may succeed. `worktree_resume_refused` means the worktree failed its safety checks, or the resume was launched from inside it. In that case the result's `errors` array says whether running the same resume again continues without the worktree, so Dana should read it before repeating the command.

To get the result for every reason, her orchestrator sets `CLAUDE_CODE_STARTUP_FAILURE_RESULTS` to `1` in the `env` option.